**Knowing when the agent is completely done**

A streaming interface built on the Claude Agent SDK sees many stream events as text and tool calls go by, and it needs a separate signal for the point where all work has ended. Add a second branch beside the stream event check in the `query()` loop. In TypeScript the test is `message.type === "result"`, as below. In Python it is `isinstance(message, ResultMessage)`, with `ResultMessage` imported from `claude_agent_sdk`.

```typescript
import { query } from "@anthropic-ai/claude-agent-sdk";

for await (const message of query({
  prompt: "Find all TODO comments in the codebase",
  options: {
    includePartialMessages: true,
    allowedTools: ["Read", "Bash", "Grep"]
  }
})) {
  if (message.type === "stream_event") {
    console.log(message.event.type);
  } else if (message.type === "result") {
    console.log("\n\n--- Complete ---");
  }
}
```